**Connect**, on an MCP server card in the Claude Console's Create session dialog box, lets you save a credential in a vault for a server behind an MCP tunnel (research preview on Claude Platform). It is needed when the server requires OAuth or a bearer token, because the tunnel carries traffic without authenticating to the upstream server. If the card shows **Needs vault** instead, add a vault under **Credential vaults** that holds a credential for the **Resolves to** URL. For a server with no authentication, ignore both.